Claude Code routines draw down subscription usage limits in the same way as interactive sessions do, and they carry daily limits as well. As announced on April 14, 2026, Pro users can run up to 5 routines per day, Max users up to 15, and Team and Enterprise users up to 25. Extra routines beyond those limits can be run with extra usage.